A new trend chart can start with history when the first batch of exports spans several production days. Each of those days gets its own record, but full coverage has a test: planning, production output and downtime exports must all contain the day, and every export window must extend beyond the day's end. Days that fail the test are recorded with `data_complete: false` and their gaps listed, which keeps them from looking like low-output days. The Claude for Manufacturing plugin calls this first-run back-fill for its live dashboards.